Usage limits and spend limits, on any plan, do not count the extra context Claude holds to follow a whole Slack channel, Anthropic said, even though holding that context raises usage. The company's wording on price was tied to the moment: "This update comes at no additional cost today." The statement dates from August 13, 2026 and concerns the context update to Claude Tag, Anthropic's product for working with Claude in Slack.